**Quick one for a feature comparison table: ZDR and HIPAA columns for Claude's self-hosted agent sandboxes, yes or no?**

Put "Not eligible" in both columns. Self-hosted sandboxes, the beta option in Claude Managed Agents that moves tool execution onto your own infrastructure, qualify for neither zero data retention (ZDR) nor HIPAA.

The ZDR cell deserves a footnote, though. There is a single carve-out, which is self-hosted Managed Agents under Legacy ZDR. Nothing equivalent exists for HIPAA, so that cell needs no footnote.

| Item | Status | Exception |
| --- | --- | --- |
| Zero data retention | Not eligible | Self-hosted Managed Agents under Legacy ZDR |
| HIPAA | Not eligible | None |